Players of an online mystery game chat with suspects voiced by Claude Fable 5.2. The studio's Ruby server reaches the model through a provider that lacks server-side refusal fallbacks, so a declined turn leaves the suspect silent.

On such providers the Anthropic Ruby SDK can retry a refused request itself. The `fallbacks` parameter is left out. The client is created with `Anthropic::BetaRefusalFallbackMiddleware`, which lists the fallback model under that provider's own model ID. Each conversation gets one `Anthropic::BetaFallbackState.new`, passed in `request_options` on every `client.beta.messages` call of that conversation.

```ruby
client = Anthropic::Client.new(
  middleware: [Anthropic::BetaRefusalFallbackMiddleware.new([{ model: fallback_model_id }])]
)

state = Anthropic::BetaFallbackState.new  # one per conversation

response = client.beta.messages.create(
  model: fable_model_id,
  max_tokens: 16000,
  messages: history,
  request_options: { fallback_state: state }
)
```

A player who starts a new conversation gets a new state object.